A graduate student shared her Claude chat about a survey design with her advisor, hoping he would type a few follow-up questions straight into it. He writes back that he can read everything but sees no way to respond.

Nothing is broken. A Claude chat shared with specific people by email invite is view only. The advisor can read the snapshot, but he can't reply, continue the conversation, copy the chat into his own Claude account or download files from it. The student also has no setting to change this, because edit access can't be granted on a shared chat.

For his questions to reach Claude in that conversation, the student has to ask them herself in her own chat. She can then click "Update shared chat" in the share dialog so he sees the new messages.